Containers are back up at a wholesale bakery, and the morning shift is waiting to send delivery-note photos to the ordering agent. Running containers aren't yet the signal to reconnect. After a Docker Compose stack for self-hosted Claude Managed Agents is restarted for the Files API (in preview), two log checks have to pass first:

```bash
docker compose logs cma-server | grep 'file store'
docker compose logs sandbox
```

The first command should print `the file store works: the server wrote, read and deleted an object`. If it prints `the file store failed its check`, the line's `error` field explains why, and if it prints neither, the logs show whether the server started. The second command should show `sessions get their files under /mnt/session`. Clients start again only when both results are present.